**Q: Webhook handler for multiagent sessions in Claude Managed Agents. How do I tell which thread fired an event?**

Read the `session_thread_id` field. Since June 9, 2026, the `session.thread_*` webhook events include it, and its value identifies the multiagent thread that triggered the event. The pattern `session.thread_*` means the events whose names begin with `session.thread_`.

If your handler was written before that date, it may not look for the field yet. Update it to pull `session_thread_id` from each `session.thread_*` event, and use that value to attribute the event to the right thread, for example when you log activity separately for each thread.